Permanent, organization-wide and not transferable: those three traits describe one configuration on Claude Platform on AWS. Once it is on, nobody with administrator rights can turn it off. It covers the entire organization, and having it in a different Anthropic organization doesn't bring it along. The configuration is HIPAA readiness. Its scope is laid out in the feature eligibility table, in the list of what it doesn't cover, and in the HIPAA Implementation Guide, which sets out requirements, covered features and what to confirm with the account representative.